**Users upload phone photos of car damage and I forward them to the Claude API untouched. Should I resize first, and to what?**

Resize before sending, down to the minimum resolution that your task needs. A safe default is 1280×720, which caps each image at about 1,200 tokens. With Pillow in Python:

```python
from PIL import Image

photo = Image.open("assets/damage_photo.jpg")
thumb = photo.copy()
thumb.thumbnail((1280, 720))
```

In the Claude Cookbook's cost optimization example of August 9, 2026, which used Opus as its default model, the raw claim photo cost about 4,000 tokens. A 4x downsample still let the model answer whether the bumper was dented. Images are tokenized by pixel area, so any resolution beyond what the question requires adds input cost.